A Windows device can still connect an SSH remote session when Claude Desktop itself can't start the helper that displays OpenSSH prompts, because the app's built-in SSH client makes the connection in its place. That fallback requires Claude Desktop 4.16336.0 or later, with `sshTransport` either unset or set to `auto`. To remove the block, an admin allows the helper programs in application control and asks the user to retry. These steps answer the card titled "This computer won't start Claude's SSH sign-in helper".